With ten minutes left before a meeting, the developer of a moving company's truck-scheduling assistant realizes that the failed credential change won't be solved today.

The assistant uses an MCP tunnel in Claude Enterprise, installed with Docker Compose. The old tunnel client is still serving, but on a restart it reads whatever connect token sits in `data/connect-token`, and that is now the new one. After removing the failed second client, the developer should put the old token back by rerunning the **Store the new token** command from the deployment directory and entering the old value:

```bash
(
  sudo -v && printf 'Connect token: ' && read -rs TOKEN; echo
  [ -n "$TOKEN" ] && printf %s "$TOKEN" |
    sudo install -m 0400 -o 65532 -g 65532 /dev/stdin data/connect-token &&
    sudo ls -l data/connect-token
)
```

This needs a copy of the old token. Confirm that your secrets manager holds it before the switch overwrites the file, and keep it there until it's revoked.